The report template of S&P Global's earnings-preview-beta skill renders two of its figures as HTML tables instead of charts. The business segment revenue table has the columns Segment | Latest Q Rev ($M) | % of Total | y/y Change. The competitor comparison table has the columns Ticker | Company | Mkt Cap ($B) | LTM P/E | NTM P/E | YTD % | 1-Yr %, and the subject company's row is highlighted with the `highlight-row` class. The y/y change cells and the return cells are color-coded with the `pos` and `neg` classes.